**What's the "dreaming" notebook in the Claude Managed Agents cookbooks about?**

`CMA_dreaming_with_a_dynamic_workflow.ipynb` builds a small working "dream", a nightly process that turns an agent's past sessions into memory for later ones. First you export the agent's finished sessions as transcripts. A dynamic workflow then distills those transcripts into a wiki-style memory store, which future sessions mount read-only. The whole thing is run every night from cron. The notebook is an applied cookbook for Claude Managed Agents, Anthropic's hosted runtime for stateful, tool-using agents, and sits in the `managed_agents` folder of the anthropics/claude-cookbooks repository.